On a 3D printer store's product pages, shoppers type things like "What materials does this print, and which service plans can I get?" The page already has the printer's description, but plan details sit in a separate knowledge base. Today the developer answers the first half and links out for the rest.

With the Claude Messages API, a single cited answer can cover both halves. Send the description beside the question as a `search_result` block, the format for your own content that Claude can cite, and offer a custom tool such as `search_knowledge_base` in `tools`. When `claude-opus-5-6` calls the tool for the missing plan information, the application returns what it found as a second `search_result` inside a `tool_result`. The answer can then cite the description for the materials and the tool's result for the plans. Both blocks need `"citations": {"enabled": true}`, and no special prompting is required.